**I figured one of the managed policies for Claude Platform on AWS would cover attaching a role to my agent for scheduled runs. Do I need anything beyond that?**

You do. The IAM principal that sets the role on a Claude Managed Agents agent, through its `execution_identity` field, needs `iam:PassRole` on that role. No managed policy grants `iam:PassRole`, so you have to grant it to the caller yourself. The role must also be in the same AWS account, which rules out pointing at a role in another account. On Claude Platform on AWS, scheduled deployments (beta) use this role to create the session for each run, and it can be set only when the agent is created.